# Document blocks and image blocks compared

A deployment read through the Anthropic Terraform provider's `anthropic_beta_deployments` data source (the provider is in public beta) includes `initial_events`, the events sent to each session immediately after creation. When the event is a user message, its content blocks appear in the array `items.initial_events.user_message.content`. Three block types are nested there: `document`, `image` and `text`. The first two both have an attribute named `source`, but they differ in how much else they carry.

| Attribute | `document` block | `image` block |
|---|---|---|
| `source` | The source of the document data | The source of the image data |
| `title` | The title of the document | Not present |
| `context` | Additional context about the document for the model | Not present |

A document block has three read-only attributes. Two of them, `title` and `context`, are strings that describe the document, and the third, `source`, is a nested set of attributes. An image block has a single read-only attribute, `source`, with no title or context beside it.

The `source` attribute of a document has four nested variants, named `base64`, `file`, `text` and `url`. The image `source` has three, `base64`, `file` and `url`, so the `text` variant belongs to documents alone.

The name `text` appears at two depths in this schema. Directly under `content` it is one of the three block types. Under `content.document.source` it is one of the four document source variants.